**A teammate wants to add our queue service as a second audience on the Idira SWA token we send to Anthropic. Any harm?**

Yes. The JWT-SVID is the short-lived token that Idira Secure Workload Access (SWA) issues and your workload exchanges for Claude API access through Workload Identity Federation. If it also lists another service's audience, that service could present it to Anthropic. Request only the Anthropic audience, as in this spiffe-helper `helper.conf` block:

```text
jwt_svids = [{
    jwt_audience       = "https://api.anthropic.com"
    jwt_svid_file_name = "token"
}]
```

On the rule side, `audience` should be the same value. Leaving `audience` out of a federation rule doesn't turn the check off: the rule still checks for `https://api.anthropic.com`.